**Q: Three cases, one Claude Console org: a cron job on a plain server, a pipeline with an identity provider, and me poking around by hand. Which admin credential for each?**

Taking them in order:

1. **Cron job:** if its platform has no identity provider, use a Console Admin API key, a stored secret owned by the organization.
2. **Pipeline:** its platform has an identity provider, so use a short-lived token with the `org:admin` scope.
3. **You at a terminal:** a token with the `org:admin` scope fits here too.

A fourth case is a tool that accepts only a key, which calls for a Console Admin API key. Check the task as well. Only the key reads the Compliance API's Activity Feed, only the token manages service accounts and federation, and by default only the token performs sensitive actions such as inviting members.